# Writing Test Fixtures for a Claude Async Tool Loop in Python

Fixtures make it easy to check the blocks that your loop builds for async tools, the Claude API feature in which a slow custom tool call gets a quick first result and its outcome later. These follow a `run_tests` call with the id `toolu_01` and a call to the wait tool, `toolu_02`, whose `input` was `{}`.

```python
TOOLS = [
    {
        "name": "run_tests",
        "description": "Run the test suite of one package. A run takes minutes.",
        "input_schema": {
            "type": "object",
            "properties": {"package": {"type": "string"}},
            "required": ["package"],
        },
    },
    {"type": "wait_20261101", "name": "wait"},
]

FIRST = {
    "type": "tool_result",
    "tool_use_id": "toolu_01",
    "content": "Started job 12. The tests are still running.",
    "status": "running",
}

LAST_MESSAGE = {
    "role": "user",
    "content": [
        {"type": "tool_result", "tool_use_id": "toolu_02", "content": "A result arrived."},
        {"type": "tool_result", "tool_use_id": "toolu_01",
         "content": "227 passed, 1 failed: test_login"},
    ],
}
```

`TOOLS` is passed as `tools` to `client.messages.create`. Both results for the test run share `toolu_01`, and the second travels in the same `user` message as the answer to `wait`.

Write these test cases:

1. **The first result has `"status": "running"`.** Remove the field from `FIRST` and the block becomes the final result, even though its text says "still running". The call would then take no late results.
2. **The closing result may omit `status`.** With neither `status` nor `is_error`, a block means `completed`.
3. **Both error forms are treated alike.** `is_error: true` and `status: "failed"` have the same meaning.
4. **The two fields never meet.** Reject any block that holds `status` and `is_error` together, regardless of their values.
5. **A failure explains itself.** If the test runner crashes and you send `failed`, assert that `content` is text and isn't empty, which is also the rule for `is_error: true`.